**Why a plugin's SessionEnd hook only gets 1.5 seconds**

*Q: I assumed Claude Code waits as long as a hook's `timeout` says. My plugin ships a SessionEnd hook with a generous timeout, yet it's stopped almost immediately on exit. What am I missing?*

A: SessionEnd hooks share an overall time budget, which defaults to 1.5 seconds. Claude Code does raise that budget automatically, to the highest per-hook `timeout` it finds configured in settings files, with a ceiling of 60 seconds. The catch is where the hook comes from: timeouts on plugin-provided hooks don't raise the budget, so your plugin's value doesn't extend it. If you need more time, override the budget with the `CLAUDE_CODE_SESSIONEND_HOOKS_TIMEOUT_MS` environment variable, which takes a value in milliseconds.